A school district's IT coordinator, Helen, removed a former developer yesterday, yet his name still appears on the **Members** page of the Claude organization at claude.ai. He had used Claude Desktop to run Claude Code on a district server over SSH.

To finish offboarding a member who is still listed, Helen follows three steps:

1. She selects **Sign out everywhere** in his row's menu, which ends his sign-ins, including those on remote machines.
2. The district's identity provider manages membership through SCIM, so she has an Owner select **Check for updates** under **Directory sync** on the **Members** page, then **Sync** in the dialog. This step applies only to organizations that use SCIM.
3. She checks the **Members** page again after any sync finishes.

If he is still listed at that point, Helen contacts Anthropic support.